The automated release PR pipeline of anthropics/anthropic-sdk-php, the repository of the Anthropic SDK for PHP, is the automatic route for publishing the SDK. Changes made to the repository via this pipeline should publish to Packagist automatically. CONTRIBUTING.md adds that if changes aren't made through the automated pipeline, "you may want to make releases manually."